**Am I paying for the writing-speed text that gets added to my Claude Sonnet 5.6 requests?**

You aren't. The Claude API adds a short note to the system prompt that gives Claude Sonnet 5.6 its approximate writing speed, and the text of that note isn't billed.

Free doesn't mean that it takes no space. The note counts toward the context window, and if you use a task budget, it counts toward that too. Allow for it when a request runs close to either limit, since you can't remove it: the note arrives even without a system prompt, and no request parameter disables it.